**`$.command.register` in a Claude Code mod**

`$.command.register` is a method of the mods API (`$`) that adds a slash command to Claude Code v2.1.287 or later. It takes an object with a `name` and a `description`. The example mod `first-mod` awaits it in a `session.start` hook, the handler that runs as the session begins, and then returns `next(e)` so startup continues. The name `tally` produces the command `/tally`.

```javascript
on('session.start', async ($, e, next) => {
  await $.command.register({
    name: 'tally',
    description: 'Show how many tool calls Claude has made',
  })
  return next(e)
})
```